**Authenticating calls that manage a service account's workspaces in the Claude API**

Adding a workspace to a service account, listing its workspaces or removing one through the Claude API cannot be done with an Admin API key, because those endpoints do not accept one. A caller gets the right credential either through a workload identity federation (WIF) rule or by running:

```
ant auth login --scope org:admin
```

Either route supplies what the add, list and remove endpoints require: an OAuth access token with the `org:admin` scope.